Claude Chat is the Claude web and desktop app, found at Claude.ai. It is a chat interface for conversational drafting, research and analysis, and it runs in the browser, on desktop and on mobile. Anthropic's guide "Claude for the financial industry" says it is often the first place a new user starts. The guide's examples are an analyst summarizing an earnings transcript or pressure-testing a thesis before a memo goes to the committee.